**Worked example: one Angular project and the Form.io plugin's skills**

Suppose a developer is making an event sign-up application in Angular and has added the Form.io plugin from the Claude marketplace. Three stages of the work correspond to three of the plugin's skills.

*Stage one: the application.* The developer wants an Angular app built around a Form.io project. This matches formio-angular, the skill that implements the Angular framework for the Form.io skill library. It routes between two branches, and one of them builds or extends an Angular application around a Form.io project with `@formio/angular`.

*Stage two: a resource module.* Later the developer needs an Angular module for one Form.io resource, say attendees. The formio-angular-resources skill, an Angular-explicit extension sub-skill, adds one resource NgModule, and it can also regenerate or repair one. The thing to check first is the workspace, because the skill applies where `AppModule` already has `FormioAppConfig` wired.

*Stage three: server-side behavior.* Finally the developer wants an email notification and a role assignment. Both are powered by Form.io actions, the server-side behavior layer. For configuring them the plugin offers formio-actions, a deep reference. The same layer also powers authentication, webhooks and form-to-form saves, so a later request for a webhook or a form-to-form save would lead back to formio-actions.